**A gateway model with the wrong assumed capacity**

Lin administers an internal gateway that exposes a model to developers under a custom ID. Developers using Claude Code through the gateway notice that it assumes the model holds a different amount of conversation than the gateway really serves.

The amount in question is the context window, measured in tokens. `CLAUDE_CODE_MAX_CONTEXT_TOKENS` overrides the context window size that Claude Code assumes for the active model, which makes it the variable for correcting the window of a gateway or custom model ID. Suppose Lin's gateway serves a window of 150,000 tokens. Developers add that figure to `~/.claude/settings.json`:

```json
{
  "env": {
    "CLAUDE_CODE_MAX_CONTEXT_TOKENS": "150000"
  }
}
```

The override does not behave identically everywhere. How it applies depends on how Claude Code resolves the model ID, so Lin needs to take the gateway's particular ID into account before recommending a value.